To react when AI Companion's state changes in an embedded Zoom meeting on Android, an app overrides two callbacks. A change in active state arrives at `onAICompanionActiveChanged(boolean isActive)`. A change in features arrives at `onAICompanionFeaturesChanged()`, the place to fetch the list again with `getAvailableFeatures()` on the AI Companion controller (`aiController`). The partner-built Zoom plugin for Claude shows both callbacks inside a Zoom Meeting SDK `InMeetingServiceListener`, registered through `inMeetingService.addListener(...)`.

```java
inMeetingService.addListener(new InMeetingServiceListener() {
    @Override
    public void onAICompanionActiveChanged(boolean isActive) {
        Log.d("AICompanion", "Active state changed: " + isActive);
    }
    
    @Override
    public void onAICompanionFeaturesChanged() {
        List<AICompanionFeature> features = aiController.getAvailableFeatures();
    }
});
```